An idle advisor is not free on the Claude API. The definition of the advisor tool (beta) is about 1,000 prompt tokens per request, and it adds cost whether or not the executor model ever consults. Anthropic measured this on GPQA Diamond with a Claude Opus 5.5 advisor that was never called. Cost per question went up 12% for Claude Haiku 5.5 at its default `medium` effort and 25% for Claude Sonnet 5.5 at its default `high` effort.